Financial analysis that spans several documents, such as checking a company's annual filing against its quarterly filing and its trial protocol, benefits from deeper reasoning by Claude. The depth of that reasoning can be adjusted by the user. The control is the effort level, found in Claude's model menu, and turning it up is worthwhile before sending a multi-document due-diligence prompt.